**Keep working during a side task, or hold until it ends**

Priya maintains a billing service and asks Claude Code to dig through a large pile of log files. She wants to keep discussing a refactor in the meantime, but on other days she needs the findings before anything else happens.

Claude Code subagents cover both cases. A subagent is a specialized AI assistant that does a task in its own context window and returns only a summary. It can run in one of two ways. A foreground subagent blocks the main conversation until it completes, and any permission prompts are passed through to Priya as they come up. A background subagent runs concurrently, so she can continue working in the main conversation. The log search alongside her refactor suits the background, while a result she needs first suits the foreground.